To predict whether Claude will reach `uploads.example.com` after its rule is removed, check the other domain entries, the credentials, and the environment (Claude's sandbox). Those three settle the outcome, and it can be broader access than before, whether the removed rule allowed or blocked the host. This check belongs before any domain entry deletion in a Claude Tag Bundle, an operation of the Claude Tag API, which is a beta for Claude Enterprise organizations only.